A studio that generates branching quest dialogue for a role-playing game upgraded to Claude Opus 5.6. Their release plan included a fallback: if writers disliked the results, a switch would bring back the fixed reasoning allowance used on the previous model. In a rehearsal, flipping that switch produced a 400 error.

The fallback cannot work on this model. The fixed allowance is extended thinking, requested with `thinking.type` set to `"enabled"` plus `budget_tokens`, and Claude 4.7 and later models, Claude Opus 5.6 among them, reject `"enabled"` with a 400 error. They have no rollback from adaptive thinking, the mode where Claude thinks when the request calls for it. Rolling back is possible on Claude Opus 4.6 and Claude Sonnet 4.6, where extended thinking is deprecated but works. On Claude Opus 5.6, the studio should keep `thinking.type` at `"adaptive"` and tune depth through `output_config.effort`, comparing levels on its own evaluations.